**My call to list federation rules on the Claude API stops at 20 results, though we have far more. Could I just ask for 500 in one go?**

Twenty is the default page size, and 500 is above the allowed range. On the List Federation Rules endpoint (`GET /v1/organizations/federation_rules`, beta organization API), the optional `limit` query parameter sets the number of results per page. Its default is 20, its minimum is 1 and its maximum is 100.

Use `?limit=100` for the largest page. If your organization has more than 100 rules, take the `next_page` cursor from each response and pass it as the `page` query parameter to fetch the following page.